**My design assumes that after a refusal the second Claude model just continues the chain of thought the first one built up. Safe assumption?**

It isn't. When a safety classifier declines a Claude API request and fallback sends that request to another model, the fallback model usually can't read the first model's thinking, which is the reasoning that model produced earlier. Design as if that reasoning won't carry across.

Suppose a coding assistant has reasoned about a bug over several turns and a later request comes back with `stop_reason` set to `refusal`. The model that takes over should not be expected to know what was worked out in that thinking. The answer also comes from the fallback model, which might be less capable than the first, so test that path separately from the normal one.